**Q: On my self-hosted Managed Agents worker, the agent needs to look at reference files outside its working directory, but I don't want the file tools changing them. How do I set that up with the SDK?**

Two options on `AgentToolContext`, the execution context for tool calls, cover this. `allowed_roots` (TypeScript: `allowedRoots`; Go: `AllowedRoots`) lists directories, beyond the working directory, that the file tools `read`, `write`, `edit`, `glob` and `grep` can reach. `read_only_roots` (TypeScript: `readOnlyRoots`; Go: `ReadOnlyRoots`) lists directories under which `write` and `edit` refuse paths.

Add your reference directory to `allowed_roots` so the file tools can reach it, and to `read_only_roots` so `write` and `edit` refuse it. These lists apply to the file tools only and don't constrain `bash`. Managed Agents is in beta.